Every later operation on a file in the Claude Files API, such as referencing it from a message or deleting it, works from the file's ID. In Java that ID comes out of the upload itself. The developer puts the file's path into a `FileUploadParams` builder, passes the built object to `client.files().upload(...)`, and reads `id()` from the `FileMetadata` that comes back. This uses the Anthropic Java SDK 2.56.0 or later, where the Files API is out of beta and takes no beta header.

```java
FileUploadParams params = FileUploadParams.builder()
    .file(Paths.get("/path/to/doc.pdf"))
    .build();
FileMetadata meta = client.files().upload(params);
String fileId = meta.id();
```